Curious about an add-on a friend recommended, a graduate student switches it on in the middle of a long Claude Code session on his thesis analysis scripts. A couple of turns later he decides it doesn't help, but he hesitates to turn it off, fearing another slow turn. Disabling a plugin that was enabled earlier in the same session is often cheap. Claude Code restores the previous request shape, so the prefix, the start of the request that the prompt cache matches exactly, returns to what it was before. If that older prefix is still within its cache lifetime, the next request reads the older cache entry instead of rebuilding. The condition matters: the sooner he disables the plugin, the more likely the earlier entry is still there to read.